**Dividing the work and explaining it to an AI**

When you bring Claude into a project, one question is who does what. Weighing your goals against what AI can do, and splitting tasks between people and AI accordingly, is the competency that the 4D Framework for AI Fluency calls Delegation. A separate question is how to get your intent across. Stating the output clearly, steering the AI's process and spelling out how it should behave and interact make up the competency called Description.